On the activity timeline of a grant-writing agent, a nonprofit's developer wants a marker for each moment when older conversation was condensed. The agent runs on Managed Agents, and the current workaround guesses at those moments from how long a session has been going.

Guessing is unnecessary. Managed Agents performs compaction, meaning it shrinks the session's conversation history to fit the context window, and it announces each one by emitting an `agent.thread_context_compacted` event. The timeline can add one marker whenever that event appears, and counting the events gives the number of compactions in a session.

There is nothing to enable first, because compaction is always on in Managed Agents. It is in beta, listed on the Claude API, Claude Platform on AWS, and Claude Models on Google Cloud (Anthropic managed).